**Postmortem: the analysis that lost its working files (Claude Messages API, Python SDK)**

*Summary.* In this example incident, a reporting agent on `claude-opus-5-6` used the code execution tool to clean a dataset and chart it. Long jobs finished without the cleaned file, and the job log showed only the tail of Claude's work. The requests did not enable Resumable Messages (beta), which continues paused turns differently.

*Background.* Code execution is a server tool, run inside a server-side sampling loop. That loop allows 10 iterations per request by default, and hitting the limit can end the response with the `stop_reason` value `pause_turn`. The agent handled this part correctly: it added the paused content, unmodified, as an assistant message and sent the request again with the same `tools`.

*Cause 1: no container ID.* The paused response included a `container`, but the continuation never sent its ID. The next request therefore started a new container, and the files made earlier in the turn were lost.

*Cause 2: only the last response was logged.* Once a turn has paused and continued, the closing response holds just the final part of it. The earlier work was in the paused responses, which the logger ignored.

*Fix.*

```python
if response.stop_reason == "pause_turn":
    paused_responses.append(response)  # kept for the job log
    messages.append({"role": "assistant", "content": response.content})
    container_id = response.container.id if response.container else None
    response = client.messages.create(
        model="claude-opus-5-6",
        max_tokens=4096,
        messages=messages,
        tools=tools,
        container=container_id,
    )
```

The log now renders `paused_responses` followed by the final response. Follow-up questions build on a history that contains both, because carrying the conversation forward needs the paused parts too.